**Worked example: preparing for a manager meeting with Chronograph LP**

An analyst on an LP team has a meeting coming up with one of the team's GPs. The LP (limited partner) is the investor, and the GP is the fund manager. The team has the Chronograph LP plugin from the Claude marketplace, which offers four components: `chronograph-cashflow-forecast`, `chronograph-commitment-pacing-planner`, `chronograph-gp-meeting-prep` and `chronograph-look-through-exposure-scan`. Agents with those same four names are included too, as is an orchestrator called `chronograph-lp-analyst`. For this meeting the analyst picks two of the four.

**First, the view across funds.** The analyst wants to know where the portfolio's underlying exposure is concentrated and uses `chronograph-look-through-exposure-scan`. This component aggregates the LP's look-through portfolio exposure across its funds. The aggregation can be read by company, by sector, by geography, by vintage, by strategy and by currency. To do this work and surface concentration, it uses the Chronograph top-exposures tool.

**Second, the view of the fund itself.** The analyst then uses `chronograph-gp-meeting-prep`, which performs three tasks according to the plugin's listing:

1. It reviews the fund's latest reporting.
2. It surfaces period-over-period changes, meaning what has changed since the last period.
3. It drafts prioritized questions for the GP meeting.

**Why the role matters.** The analyst is the intended user here because the analyst sits on the investor's side of the table. The meeting-prep skill is LP-side: the user is the LP preparing to meet the manager, and not the GP preparing to meet an investor.